A paralegal has a fresh batch of filings to put through her firm's standing review. Afterwards she wants to see what was processed, read the outcomes and get the documents back. The Kolena connector for Claude, which codifies repeated document review into Agents that apply the same rules to each new file, lists five tools for documents and runs:

```
kolena_create_upload_target
kolena_get_run
kolena_list_runs
kolena_list_run_results
kolena_download_run_documents
```

The names map onto her needs. `kolena_create_upload_target` creates an upload target. `kolena_list_runs` lists runs and `kolena_get_run` retrieves one. `kolena_list_run_results` lists results of runs, and `kolena_download_run_documents` downloads run documents. Four of the five contain the word "run"; the upload tool is the exception. All five appear in Kolena's Claude marketplace listing.